# Exercise: turn a bookmark folder into an allow-list

A team wants a Claude Managed Agents agent to read the sites in its bookmark folder through `web_fetch`, the built-in tool that fetches a URL. The tool's `allowed_domains` field names the only hosts it can reach. Convert each bookmark into a valid entry, or drop it.

| Bookmark | Result | Reason |
|---|---|---|
| `https://example.org` | `example.org` | Entries carry no scheme. |
| `example.net:443` | `example.net` | Entries carry no port. |
| `*.example.com` | `example.com` | Wildcards are rejected, and the bare domain covers its subdomains. |
| `www.example.com` | Not needed | `www.` is an ordinary subdomain, already covered by `example.com`. |
| `example.org/reports` | Not needed | `web_fetch` entries cannot carry a path, and `example.org` is listed. |
| `203.0.113.7` | Dropped | IP addresses are rejected in any form. |
| `intranet` | Dropped | Single-label names are rejected. |
| `wiki.internal` | Dropped | Hosts ending in `.internal` are rejected. |

```json
{
  "type": "web_fetch",
  "name": "web_fetch",
  "enabled": true,
  "allowed_domains": ["example.org", "example.net", "example.com"]
}
```

Some notes on the answers:

- Listing `docs.example.com` in place of `example.com` would be narrower. It reaches neither the parent `example.com` nor the sibling `api.example.com`.
- `Example.ORG/` would also be accepted, since case is ignored and so is one trailing `/`. A non-ASCII name must be rewritten in `xn--` Punycode.
- The other rejected names are `localhost`, hosts ending in `.localhost`, `.local`, `.localdomain` or `.invalid`, and bare TLDs or registry suffixes such as `com` and `co.uk`.
- For `web_search`, `example.org/reports` would be legal, provided it has no spaces, `?`, `#`, `$`, `,`, `|`, `^` or `!`. A plain hostname remains the better choice, because the provider reads the suffix as a URL pattern.